Before rolling a new plugin collection out to his university department's Claude Enterprise organization, Kwame wants a quick terminal test of the zip on his laptop, with nothing connected or saved.

Validate Plugin Marketplace Archive in the Plugins API does this: it reports whether the zipped marketplace directory would synchronize into claude.ai. One curl command is enough:

```bash
curl https://api.anthropic.com/v1/organizations/plugin_marketplaces/validate_archive \
    -H 'Content-Type: multipart/form-data' \
    -H 'anthropic-version: 2026-10-21' \
    -H "Authorization: Bearer $ANTHROPIC_API_KEY" \
    -F 'archive=@/path/to/archive'
```

`$ANTHROPIC_API_KEY` must hold an Admin API key with the `read:plugins` or `write:plugins` scope; `read:org_audit` and `read:compliance_org_data` do not grant access. The limit is 10 requests per minute per organization, shared by both validation endpoints (archive and repository). Claude Platform (Claude Console) organizations and organizations with HIPAA readiness enabled cannot use the Plugins API.